**`CLAUDE_CODE_TMPDIR` as a fix for `task output swap refused`**

Setting the environment variable `CLAUDE_CODE_TMPDIR` to a fresh directory and restarting Claude Code recovers from `task output swap refused`, the error raised when a Bash output file's path no longer leads to the file Claude Code created. There is a second route. Inspect your project's directory under the Claude Code temp directory, for example `/private/tmp/claude-501/-Users-you-my-project`. If that path is a symbolic link, or a directory that shouldn't be there, remove that link or directory itself, leave the link's target alone, and restart.